# Declaring upload support on both sides of an MCP connection

A Claude connector receives files through the experimental MCP extension `io.modelcontextprotocol/files`. The server advertises that it accepts uploads, and each call declares what the client can do. Receiving uploads is done with the low-level `Server` class of the TypeScript or Python MCP SDK. The code below is TypeScript, for `@modelcontextprotocol/server` 2.4.0.

The server's declaration goes into its capabilities at construction:

```ts
const server = new Server(
  { name: "example", version: "1.0.0" },
  { capabilities: { tools: {}, extensions: { "io.modelcontextprotocol/files": { upload: {} } } } }
);
```

The client's declaration travels with the call. Inside a `tools/call` handler, `ctx.mcpReq.envelope` has a key `"io.modelcontextprotocol/clientCapabilities"`, and the extension's settings sit under its `extensions` member, keyed by the extension's name. Anthropic's sample discards those settings in two situations and treats the call as declaring neither upload nor download. One is a `"io.modelcontextprotocol/protocolVersion"` older than `"2026-07-28"`. The other is a `revision` field in the settings, since the sample server knows no revision.

What remains, named `declared`, goes to a gate that runs before the tool:

```ts
function checkUpload(params: any, declared: any) {
  const { file } = params.arguments;
  const canUpload = declared.upload instanceof Object && !Array.isArray(declared.upload);
  if (!canUpload && file.size > 0 && file.data === undefined) {
    throw new ProtocolError(-32021, "This app can't send files to this connector, so the tool didn't run.", {
      requiredCapabilities: { extensions: { "io.modelcontextprotocol/files": { upload: {} } } }
    });
  }
}
```

Three conditions must hold together for error `-32021`: `upload` is not declared as an object, the file's `size` exceeds 0, and the file has no `data`. An array does not count as an object here. The error's `requiredCapabilities` names what the call lacked, and the tool does not run.